**Code Review for Claude Code: verifying setup**

Code Review for Claude Code can be verified by opening a test pull request (PR) on GitHub. If the repository has an automatic trigger, a check run named **Claude Code Review** should appear within a few minutes. If the repository's trigger is Manual, start the first review by commenting on the PR:

```
@claude review
```

The feature is available on Team and Enterprise plans, excluding organizations with zero data retention enabled.